**Q: Does Cowork actually touch my stuff, or does it only give me instructions to carry out?**

It acts. Claude Cowork works inside your own environment, not next to it. On your files, Claude reads what is in the folder you point it at and writes finished outputs back there. In your apps, it pulls context from whatever you have connected, such as email, calendar, messaging, drive or CRM. With your tools, it takes action instead of merely describing what you should do. By default it asks first before actions that matter, like sending, deleting or sharing.